A missing status update from Claude in an oncall-kit channel does not indicate a broken job. Posts depend on a fixed list of events, the gate list, and a cycle without such an event leaves the channel quiet while the complete report refreshes at the pinned link. An engineer who believes a post was due should raise it as a gate-list bug so that the list is amended by pull request. This behavior belongs to the weather routine, the kit's scheduled status report, in channels that run it.